The ToolUniverse integration for Claude is suited to healthcare organizations. With it they can power precision medicine initiatives, support clinical trial design and optimization with patient selection, facilitate pharmacogenomics research, improve patient stratification strategies, and extract prognostic and predictive biomarkers from multimodal healthcare datasets. It is available as a desktop extension in the Claude Desktop App.